**Q: Two quick Cowork checks via API: are Live Artifacts allowed, and is telemetry export set up?**

Both appear as Booleans in the Compliance API response from `GET /v1/compliance/organizations/{organization_id}/settings`.

Live Artifacts are pages that Cowork saves on a member's computer. `cowork_live_artifacts_enabled` reports whether members can use and share them, and it corresponds to the admin setting "Live Artifacts in Cowork".

For telemetry, read `cowork_otlp_export_configured`. It reports whether an OpenTelemetry endpoint is set for Cowork monitoring. Office agents monitoring is not covered by that field; it has a separate one named `office_agents_otlp_export_configured`.